**My CLAUDE.md says "never edit `.env`", so that file is locked down in Claude Code, right?**

No. CLAUDE.md, the project instruction file that Claude Code loads every session, is something Claude reads and follows as instructions. A line like "never edit `.env`" there is a request, not a guarantee, and putting the same line in a skill doesn't change that.

Enforcement comes from a hook, which Claude Code runs at a lifecycle event without Claude deciding whether it fires. A `PreToolUse` hook that blocks the edit to `.env` is what enforces the rule. Whenever a rule must hold every time, make it a hook and don't depend on a prompt instruction.